# Troubleshooting addTools() and removeTools() in the Anthropic TypeScript SDK

These entries cover `BetaToolRunner`, the beta loop created by `anthropic.beta.messages.toolRunner()`, when it runs with `betas: ['inline-tools-2026-09-15']` and tools are changed through `addTools()` or `removeTools()`.

**A tool call returned "not found" right after a removal.** This is expected. `removeTools()`, which accepts tool objects or names such as `'query_database'`, stops running the tool immediately, so a call already present in the message you were handling gets the same error as a call to an unknown tool. Calls that had already begun still finish. With a server tool, the removal does nothing beyond telling the model.

**A removed tool stayed gone after the history was edited.** A removal persists regardless of later changes to the message history. Restore the tool by adding it back:

```ts
runner.addTools(queryDatabaseTool);
```

**A change did not appear in the next request.** Check whether the turn ended in `pause_turn`. A paused turn is resent as received, and pending changes wait for the following request. Normally, the changes from one handled message go out as a single `role: "system"` message after that turn's tool results, in the order they were made, while changes made before iterating are placed after the initial messages.

**A change never reached the model.** If the run ended while the change was pending, it was dropped; waiting changes are not sent at the end of a run.

**The model returned to the original tool list after a compaction.** Rarely, a compaction response omits `tool_changes` although the summarized messages added or removed tools. The model then falls back to the tools in `tools`, and the runner does not notice. Repeat the `addTools()` or `removeTools()` call after that compaction.